**Q: If I keep working on paid credits after hitting my Claude limit, does that push back when my normal allowance refreshes?**

It doesn't. Usage credits are the pay-as-you-go billing, at standard API rates, that Pro, Max, and Ultra subscribers can enable to continue past their plan's included limits. While you're running on them, the reset schedule stays as usual: any session limit on your plan resets every five hours, and your weekly limits reset once a week. That includes the separate Fable weekly limit on Max and Ultra. Verified Ultra accounts have no five-hour limit, so only the weekly resets are relevant for them.